Scope suffixes such as `:global` and `:session:{id}` can be added, if needed, to a state ID, the unique identifier of a UI state instance in the email-agent demo's UI State and Components Specification (anthropics/claude-agent-sdk-demos repository). The scope is not part of the template definition. Actions and listeners, the code that updates UI state, determine it at runtime.